**I thought a custom skill gets created when I name it in `agents.create()` for Claude Managed Agents. Isn't that how it works?**

No, those are two different steps. The `skills` array in `agents.create()` attaches skills to an agent definition, and a custom entry there refers to a skill by an ID that comes from the Skills API. Creating the skill is the job of the Skills API's Create Skill operation:

```
POST /v1/skills
```

The path has no ID segment, since the request goes to the skills collection itself. Be careful with the method, because `GET` on that same path is List Skills. Once the skill exists, its ID (something like `"skill_abc123"`) goes into the agent definition as `skill_id`, with `type` set to `"custom"`.